# How to develop, check and declare a Claude Code plugin

These steps rely on plugin changes from Claude Code 2.1.76 through 2.1.80, released in March 2026.

**1. Load plugin directories one flag at a time.** Version 2.1.76 (March 14, 2026) restricted `--plugin-dir` to a single path so that subcommands could be supported. Two directories take two flags:

```bash
claude --plugin-dir ./lint-plugin --plugin-dir ./deploy-plugin
```

**2. Keep lasting state under `${CLAUDE_PLUGIN_DATA}`.** This variable was added in 2.1.78 (March 17, 2026) for persistent state that survives plugin updates. `/plugin uninstall` prompts before deleting that data.

**3. Configure bundled agents in frontmatter.** Frontmatter is the YAML block at the head of a definition file. The same 2.1.78 release added support for `effort`, `maxTurns` and `disallowedTools` in the frontmatter of agents shipped in a plugin.

**4. Run the validator.** In 2.1.77 (March 17, 2026), `claude plugin validate` was extended to inspect skill, agent and command frontmatter along with `hooks/hooks.json`. It catches YAML parse errors and schema violations.

**5. Declare entries in settings when that is convenient.** Version 2.1.80 (March 19, 2026) added a plugin marketplace source written `source: 'settings'`, which lets you list plugin entries inline in settings.json.

**6. Combine seed directories if you have several.** `CLAUDE_CODE_PLUGIN_SEED_DIR` began accepting more than one seed directory in 2.1.79 (March 18, 2026). Separate them with the platform's path delimiter, which is `:` on Unix and `;` on Windows.